**Each stream event in my Java app carries only a sliver of JSON. At what point can I actually deserialize it? This is Claude structured outputs.**

You can deserialize only after the whole response has arrived. Structured outputs, the Claude API feature in which the response is JSON shaped by your schema, does work with streaming, but the JSON comes spread across the stream events. Deserialization needs the full response, so the pieces have to be gathered first.

The Claude Java SDK provides `MessageAccumulator` for that job. It collects the JSON strings from the stream. When the stream is finished and everything has been accumulated, `MessageAccumulator.message(Class<T>)` converts the result and deserializes the JSON into your Java class.